`gen_ai.output.messages` holds a Messages API response's `content` on the `anthropic.messages.create` OpenTelemetry span, and it exists only on spans with Full content. Streamed requests add a condition for each source of the span. The Anthropic SDK's span has the attribute only when the application reads the stream in the way that the "Tracing a stream" guidance describes. On a stream that fails or that the application stops, the Claude API's span has it only when the API had already finished the response.